Looking up a Claude Managed Agents (beta) type in an Anthropic SDK is easier when its prefix is known. The Rust, PHP, Go, Java and C# SDKs share one, whether the type is an event type in Go, a params type in PHP, or a type in the C# SDK, which ships as a NuGet package. Their names begin with `BetaManagedAgents`, a pattern written as `BetaManagedAgents*`.